After a week with several restarts of `cma-dispatcher`, an on-call engineer counts more identity Secrets than sandboxes in the namespace. One long-lived sandbox owns three of them. She opens a ticket that calls it a bug.

The behavior is expected on the direct path (`-claim-mode direct`, which the GKE add-on needs). There the dispatcher creates each CMA session's Sandbox itself and writes a nonce Secret, which holds the per-sandbox value the pod presents to authenticate. Its only Secrets verb is `create`, so it cannot change or delete a Secret it wrote earlier. Each re-arm after a dispatcher restart therefore leaves the Sandbox's earlier nonce Secret where it is.

The leftovers last as long as their Sandbox. Every nonce Secret has an ownerReference to its Sandbox and is garbage-collected once that Sandbox is deleted. The extra Secrets on the long-lived sandbox will disappear along with it.